Lucía handles the firewall at a food distributor where outbound traffic is blocked unless a domain is approved. A friend at another company sent her the list of domains he opened for Claude in Office, and she is about to copy it.

She should first compare setups. Claude's Office add-ins (Claude for M365) require network access to specific domains, and the allowlist differs by how the organization reaches Claude. The 1P list applies when the organization uses the Anthropic API directly, with users signing in with Claude accounts and inference going to `api.anthropic.com`. The 3P list applies when it uses a third-party platform, such as Amazon Bedrock, Google Cloud Vertex AI, Microsoft Foundry or an LLM gateway. If her friend's firm signs in with Claude accounts and hers uses Vertex AI, Lucía needs the 3P list.